A printed score says nothing about whether an eval runner for a Claude app recorded `usage` as zero or omitted `model`. After a full run, such data usually can't be recovered, and whatever is missing or zero on one row is missing or zero on every case. The claude-api skill's build-eval workflow therefore inspects a written row first, checking `model`, `usage`, the trace file and the chosen guardrail fields, and repairs the runner until a row is complete. That row comes from the pilot run: all inputs when cheap, a handful otherwise.